**Q: When I fetch work queue stats for my environment from the Claude API, I assumed `depth` was the total of everything in flight, including what my workers are busy with. Is that right?**

No, `depth` is narrower than that. In the `BetaSelfHostedWorkQueueStats` object returned by the beta endpoint `GET /v1/environments/{environment_id}/work/stats`, `depth` counts the work items that are waiting to be picked up. Items that are being processed, meaning polled but not acknowledged, are reported in a separate field called `pending`. A response with `"depth": 12` therefore tells you that twelve items are sitting in the queue waiting for pickup, and you read `pending` to learn how many are in progress.